Before porting code that names an inference location in each request, check the destination platform. Amazon Bedrock, Claude in Microsoft Foundry and Claude Models on Google Cloud (Google managed) do not use such a field, and it is unavailable via the OpenAI SDK compatibility endpoint. Claude Platform on AWS, Claude Models on Google Cloud (Anthropic managed) and the first-party Claude API do accept it. The field is `inference_geo`, for Claude 4.6 and later models.